FreshTrak Health is the Mid-Ohio Food Collective platform behind the Mid-Ohio Farmacy program. Through it, providers at partner health systems screen patients for food insecurity and refer them to the Food Collective, with a link to the electronic health record. Anthropic's case study reports that the team used Claude to build the integration, which carries the referral into FreshTrak (the food bank's pantry software), enrolls the patient, records every Farmacy visit, and sends the outcome back to the care team.